A front-end designer is laying out the chat window of a shopping app and needs to know whether the assistant's written answer arrives before or after the components it presents, so the screen does not jump around.

In the anthropics/commerce-agents repository the order depends on the model. On the Claude 5.5 models, such as the shopping default `claude-sonnet-5-5`, the reply's text comes after the components, in a round of its own. On earlier models, the text comes ahead of the components, and the chips end the turn; the repository names this behavior `close_on_presentation`.

The split belongs to the two turn loops that the config's `append_only_history` selects. That value is true for models after Claude 5.0, which return text written beside a tool call as a hidden thinking block. The designer should check which model the deployment uses before fixing the layout.